Sofia built an invoice processor for a catering company. It takes a supplier invoice and a cost centre, then runs three fixed calls to Claude. Staff like it, but now they ask it to compare suppliers or plan next month's orders, and they grumble that the form demands the same two fields every time.

These complaints are the known downsides of the pattern she chose. Her processor is a workflow, a predefined series of calls to Claude for a known problem. Workflows are far less flexible than agents, in which Claude is given tools and plans its own steps, because a workflow is dedicated to specific types of tasks. The user experience is generally more constrained too, since the exact inputs to the flow must be known. Sofia keeps the workflow for invoices and treats the new requests as separate problems.